**Decision guide: which change comes next in the support-desk worklist**

In Anthropic's single-agent-loop-kit repository, the support-desk app's as-tool example plan (audit date 2026-10-09) keeps a worklist of changes that move a router and its subagents toward a single loop. Each change takes one line and is scored as a variant, a named version of the app.

**Which kind of change goes first?** Merges lead, folds follow, and as-tool changes come last.

**Which goes first within a group?** The one with the highest traffic. For this app the rules gave the following default order:

1. Merge `orders` and `shipping` into one subagent (56% of traces).
2. Fold `returns` into a skill plus tools (25% of traces). Being the first fold, it also turns the router into the main agent.
3. Fold `account` (15% of traces).
4. Call `diagnostics` as a tool with a structured result (12% of traces).

**Must item 1 be a merge?** The plan calls skipping the merge a fair alternative. Both agents are thin, with 60 and 80 tokens of prompt and read-only tools, so the pair could be folded in a single change. That route saves one eval run. Its cost is losing the safety of a step in which the main agent does not change.

**What is a new variant compared with?** The last variant that was kept. A reverted variant holds on to its number and is skipped.

**What number does it get?** Numbers follow the order in which changes are actually made, so each is filled in when its change starts.

**Should routing accuracy decide the comparison?** The plan did not use `evals/routing_accuracy.jsonl` for that. The file checks the router's first pick of subagent on 8 inputs and has no runner, and a single loop has no route to grade.